**Editing exercise: marking up a flawed first reply from a latency session**

A developer typed the bare subcommand `/claude-api latency-optimize`, which looks for ways to shorten Claude API wait times. The draft reply below breaks several of the workflow's rules.

> 1. Before I start: should I look at chat or search, do you want a report or a table, and how often should I check in?
> 2. Your system prompt is long, so cutting it will make things faster.
> 3. I removed two duplicate instructions. This is a safe win.
> 4. May I spend money on timing runs? Restriction questions follow.

**Line 1.** One numbered item holds three decisions, and decisions are counted per thing the user must decide. Apart from the restriction questions, a first reply carries zero or one. That decision goes last, after the findings, and covers only what the request and the repository leave open.

**Line 2.** Length alone settles nothing. The Input tokens lever calls for saying what the prompt contains, what could be dropped, and which part of the wait a shorter prompt would move.

**Line 3.** Repeated instructions are a real target: `/claude-api prompt-audit` catches those, along with dated ones and ones that contradict each other. The edit remains a proposal, though, until an eval shows that quality held and a measurement shows a shorter wait on this workload. A bare subcommand also gives no permission to edit, so the change should be described and offered.

**Line 4.** The request has no price and sits in the wrong place. Printed before the `AskUserQuestion` call that asks about restrictions, it never receives a reply. Approval for billed measurement is requested after the answers, priced on them, as the last thing in the turn.